No maintainer has yet agreed to back Mei's proposal for the Model Context Protocol (MCP), so she left that line of her draft blank and pasted a link to her personal notes where a link seemed to be expected. Both lines have a defined form under SEP-1850, the MCP process proposal created 2025-11-20 (Final, kept as a historical record).

A sponsor is a Core Maintainer or Maintainer who champions a SEP, MCP's term for a proposal, through review. The `Sponsor` field holds that person's `@github-username`, or "None" while the author is still looking for one. The `PR` field points to the pull request:

```markdown
- **Sponsor**: None
- **PR**: https://github.com/modelcontextprotocol/specification/pull/{NUMBER}
```

Mei writes "None", replaces her notes link with the pull request address, and tags potential sponsors from the Maintainers list to ask for backing.